Unit tests for a subtitle editing tool's admin service need a realistic fixture. The service reads and changes which GitHub repositories Claude can use from Slack, and the developer wonders whether reads and changes require separate mock payloads.

They share one shape. The Claude Tag API (beta header `experimental-claude-tag-2026-10-21`, Claude Enterprise organizations only) describes the repositories of a Claude Tag Bundle, which grants access wherever it is attached in Slack, with this object:

```json
{
  "type": "bundle_repositories",
  "bundle_id": "capp_011CZkZjLP1cWxj5EtMmdgbq",
  "repositories": ["acme-labs/*", "acme/api"],
  "read_only_repositories": ["acme/docs"]
}
```

`repositories` is the write access list, and `read_only_repositories` is the read-only list. A retrieve request returns the object as it currently stands. An update returns the same fields with both lists as they are after the change, so a single parser covers both responses.